**I put `ultracode` in a prompt passed to Claude Code with `-p`, assuming it works everywhere, and no workflow started. Bug?**

That is the expected behavior. The `ultracode` keyword starts a dynamic workflow, a script that orchestrates many subagents, only in a prompt that you type yourself. It counts at the interactive prompt, in an IDE extension panel, in a Remote Control client, or in an Agent SDK application that stamps the `origin` of your keyboard input as `{ kind: "human" }`.

The keyword doesn't start a workflow when it reaches the session in any of these ways:

- a prompt passed with `-p`
- a prompt that an Agent SDK application sends without stamping it as human input
- a scheduled task prompt
- a webhook payload or pull request comment relayed into the conversation